Company details gathered through Apollo or Clay during lead triage are not written back to the CRM: Anthropic's small-business plugin tells Claude never to do so from the lead-triage skill. The enriched values go through the company-fit table used for associated companies, and the affected rows are flagged "fit from enrichment" among the caveats. An owner who does want company records created is offered a later hygiene run, subject to a write gate, through `crm-autopilot`.